Nadia builds a research agent that customers deploy on different clouds with different Claude models. She keeps a hand-written table that decides, per model, whether to send the flag for reasoning between tool calls, out of fear that the wrong combination will be rejected.

The flag is the `interleaved-thinking-2025-05-14` beta, which lets extended thinking (type `"enabled"` with `budget_tokens`) happen between tool calls. On five platforms the table is unnecessary: the Claude API, Amazon Bedrock (`bedrock-mantle`), Claude Platform on AWS, Claude Models on Google Cloud (Anthropic managed), and Claude Models on Google Cloud (Google managed). They accept the beta on any model and ignore it where it has no effect, as on Claude Opus 4.6.

For customers on Amazon Bedrock (`bedrock-runtime`), Nadia sends `interleaved-thinking-2025-05-14` in the `anthropic_beta` array of the request body.